**Q: I'm new to audience planning. Am I right that with Dun & Bradstreet's plugin for Claude I can just describe the audience I want in ordinary words, and that it handles consumers as well as businesses?**

Yes, that matches what Dun & Bradstreet says about D&B Digital Audiences in the Claude marketplace. The listing states that users can rely on natural language in Claude to discover relevant business and consumer audiences. It names two further uses: exploring targeting opportunities and accelerating campaign planning. As for where the information comes from, the listing credits audience intelligence from Dun & Bradstreet and from Eyeota, which it identifies as "a Dun & Bradstreet Company."